Hours instead of a multi-week elicitation and refinement cycle is the expected drop in time between an idea's first conversation and its committed proto-spec, with git history supplying the timestamp. That figure is the leading indicator. Lagging results come from the proportion of proto-specs a product owner takes into Design instead of closing, called the survival rate, and from how many edits a proto-spec receives once the first `spec.md` (the requirements and design spec) for that change is committed. Anthropic's AI-native SDLC playbook uses these measures for its `intent.md` play.